A developer running a homework-help app notices that a few students get a blank bubble where Claude's answer should be, and others get an answer that breaks off in the middle of a sentence. Nothing appears to have crashed.

One cause to check is a refusal. The Claude API has safety classifiers, which are checks that run on both requests and responses. When a classifier declines a request, what comes back is a refusal: a normal response that carries either no answer or only part of one. A refusal can end the response before any output, which matches the blank bubble, or partway through it, which matches the broken-off answer.

The homework app should detect this case by looking for `stop_reason` set to `refusal`. It can then usually get the student an answer by falling back to another model, meaning sending the same request to that model.